Before a single credit is spent, a fitness coach wants to see what he is about to buy. The QuickDesign skill in the anthropics/claude-plugins-community repository handles this with Gate 1. Once Claude has resolved the uploads, prompt and model selection, it prints a plan summary in this format, where R2V means reference-to-video and "cr" means credits:

```
PLAN SUMMARY
============
Type:        Multi-segment UGC video (3 segments + voice continuity)
Model:       Seedance 2.0 R2V + nano-banana-2 (per-segment edits)
References:  ~/path/to/source.png (1 source image)
Style:       Single-ref talking-head (Style A)
Script:      47 words → 24s total → 2 segments

Seg 1: 24 words / 12s — wide opener
Seg 2: 23 words / 12s — close reveal (reuse source ref, no edit)

Voice continuity: --reference-audio from Seg 1 mp3 → Seg 2

Estimated cost:
  Seg 1 R2V (12s, 1080p):  480 cr
  Seg 2 R2V (12s, 1080p):  480 cr
  Total Seedance:          960 cr

OK to proceed, or want to adjust duration / resolution / audio / aspect?
```

Claude then waits for "yes / proceed / go" or a tweak. If the coach steps away to train a client and says nothing, nothing runs, because the skill tells Claude not to infer consent from silence.